**Questions and answers on the tabular-review Excel workbook**

These answers describe the Excel Output Spec of the tabular-review skill, found in the corporate-legal plugin of Anthropic's anthropics/claude-for-legal repository.

*Which sheets does the workbook contain?*
There are four: the main grid `Review`, the verification work queue `Flags`, the column definitions in `_schema`, and the counts and reminders in `_summary`.

*May Claude deliver only the table?*
No. The spec forbids writing the table without `_schema` and `_summary`, on the view that self-documentation is what makes the file trustworthy.

*How can someone tell later what each column was asking?*
The `_schema` sheet answers that. It copies the definitions in `.review-schema.yaml` at one row per column, showing id, label, type, options and prompt. The spec's example is a partner opening the file six months later and seeing exactly what was asked.

*Where are the totals?*
They are on `_summary`, which gives the run date, the number of documents and the number of columns, plus per-column counts of answered, not_present, unclear and needs_review. The sheet also names the columns flagged by the normalization pass and includes the verification reminder text.

*Why is there no confidence score?*
The spec rules out a confidence percentage column. Its words are: "It's not information. The state + quote is the signal."

*What happens to a quote that is too long for its cell?*
Claude must not cut it short. The text is wrapped, or the full quote goes into the cell comment.

*Can cells in the data region be merged?*
They cannot, because lawyers will sort and filter the grid.